**A test device with Server-side Auto mode checks off**

A Claude Desktop device on an LLM gateway can have **Server-side Auto mode checks** (`inferenceGatewayAutoModeServerChecks`) off without anyone having disabled it. The app may be unable to read the key's value, or an earlier version, which defaults to off, may be running with the key unset. An administrator switching it off is the third cause. Enabling the setting for that device is the fix, and an app update is an alternative on earlier versions. The diagnostic report marks this as `not_requested`, with reason `betas_disabled` and a `switch` of `off`.